A release engineer at a logistics firm tracks each revision of the company's in-house add-on in a spreadsheet, and the sheet is always out of date. He wants his Rust release script to publish a new revision and look up earlier ones.

Plugin versions in the Anthropic Rust SDK cover this, through the beta resource `client.beta().organization().plugins().versions()`. To add a version, he calls `create(VersionCreateParams)`, which sends `POST /v1/organizations/plugins/{plugin_id}/versions`. To read one version, `retrieve(VersionRetrieveParams)` sends `GET /v1/organizations/plugins/{plugin_id}/versions/{version}`. Awaiting either call returns a `BetaPluginVersion`. The spreadsheet's replacement is `list(VersionListParams)`, a `GET /v1/organizations/plugins/{plugin_id}/versions` request that returns `Page<BetaPluginVersion>`.

```rust
// params: VersionListParams
// returns Page<BetaPluginVersion>
client.beta().organization().plugins().versions().list(params).await
```